At a 3D printing shop, a quoting assistant slices customer models in the background through async tools on the Claude Messages API. The developer put the cleanup on the line after the loop. When a request fails, the exception skips that line, slicer jobs keep working, and their calls are never closed.

Anthropic's Python async tool loop tutorial ties cleanup to every exit with `try` and `finally`:

```python
try:
    run_loop()
finally:
    end_running_calls()
```

Here `run_loop()` exchanges messages with Claude. `end_running_calls()` adds unsent final results to `messages`, stops the work still in progress, and ends each of those calls with a `failed` result. Because it sits in `finally`, it runs after a normal finish, after a failed request, and after an error during a wait.